**Using the claude-code-playground-mods marketplace**

Installing a mod from claude-code-playground, as opposed to loading it for one session, starts by registering the repository's `claude-code/mods` folder as a local marketplace. Running `claude plugin marketplace add ./` in that folder does this. The mod that previews risky shell commands, Blast Radius, is then addressed as `blast-radius@claude-code-playground-mods`. The first line below installs it in Claude Code and the second takes it out again; both use `--scope user`.

```bash
claude plugin install blast-radius@claude-code-playground-mods --scope user
claude plugin uninstall blast-radius@claude-code-playground-mods --scope user
```